At three in the morning, a junior developer on his first rotation faced a page about failing requests. His team had never written down how to rank an incident, and he did not know what to consider first.

For cases where a team's oncall memory (the shared notes on how that team runs oncall) is silent, the `incident-investigate` skill in Anthropic's claude-tag-oncall plugin gives Claude four questions to ask, roughly in this order:

1. How broad is the user impact?
2. Is it growing?
3. Is data, money, or safety at risk?
4. Is there a workaround, and is margin left?

The same questions help when Claude needs to argue for a level. If the team's own severity levels are recorded in the memory, those levels win over this reasoning.